**When I retry a refused Resumable Messages turn on a different model, must the rest of the request be identical? And what about my message thread?**

Not every field is locked. In a retry on another model with Resumable Messages (beta on the Claude API, header `resumption-2026-10-08`), apart from `resumption`, the request can also change the fields that a fallback credit retry can change. Those are the fields that the fallback credit matching rules class as "Can change" or "Can be removed, not added".

If the conversation is on a message thread, send the full conversation in the retry, either in a new create request or without `thread`. Both rules hold whether the other model takes over the turn or starts it again.